**No new vendors, no new procurement overhead**

Avoiding new vendor relationships and added procurement overhead were two advantages that Melissa Dunham, Senior Director of Information Technology at Jamf, cited for the company's API layer for Claude. She also said it mapped cleanly onto the cloud security and compliance controls Jamf already had, such as SOC 2 and ISO-27001, and sat naturally within Jamf's infrastructure and procurement frameworks. The platform she was describing in Anthropic's case study was Amazon Bedrock.